Finding savings in a Claude API workload does not have to be manual, because Claude Code can do the profiling and the search. To see where tokens are spent and have the levers applied in sequence, caching first, enter:

```text
/claude-api cost-optimize
```

To look for a lower-cost configuration next, move to the directory containing your evaluation and enter:

```text
/claude-api hillclimb
```

Both commands belong to the Claude API skill.